Does moving an effort switch and a tool addition to a different point in a session hurt an agent's results? For a Claude Sonnet 5 triage agent whose conversation was summarized once the prompt passed 80,000 tokens, Anthropic found little movement. Out of 20 labels, all three August 24, 2026 arms got 14.2 right on average. A fourth arm on August 25, which made the edits on the request that set off compaction, reached 14.7. Label accuracy barely varied with the timing of these cache-breaking changes.